**Q: I'm new to Claude Code and thought `/ship` always commits and pushes for me. It finished and my changes are still sitting there locally. Did it fail?**

`/ship` doesn't always do those steps. In some cases it leaves the commit or the push to you, and its message explains why. That message can begin with any of these:

- `Nothing committed or pushed`
- `Nothing pushed`
- `I didn't push anything`
- `There is no pull request to watch`
- `This branch has no open pull request`

Read the reason and take the step that fits it, for example moving your commits off the default branch or committing a flagged file yourself. Then run `/ship` again with the same arguments that you used the first time.